# Hiding Claude Code's bundled skills and built-in commands from the model

Some Claude Code users want the model not to see the bundled skills, the workflows or the built-in slash commands. Version 2.1.169, dated June 8, 2026, made it possible to hide all three from the model. The control came in two forms: an environment variable named `CLAUDE_CODE_DISABLE_BUNDLED_SKILLS` and a setting named `disableBundledSkills`.